The operations lead of a trade association records all-day Zoom workshops on an old Windows laptop with little free storage. He asks the developer of their recording app what happens if space runs out mid-afternoon, and whether the app can warn him.

A Zoom Meeting SDK local recording on Windows saves to the local disk and will stop if that disk is full. For this reason the local-recording guide in the partner-built Zoom plugin (Anthropic's knowledge-work-plugins repository) advises monitoring `Recording_DiskFull`. It is one of the five values of the `RecordingStatus` enum and means a disk full error.

Local status changes are delivered to the recording event listener, a class derived from `IMeetingRecordingCtrlEvent`, through this callback:

```cpp
virtual void onRecordingStatus(ZOOMSDK::RecordingStatus status) override;
```

The developer can compare `status` with `Recording_DiskFull` inside it and show the operations lead a message when they match.